`"unknown"` is the verdict in the top-level `status` field when the Claude API's beta `mcp_oauth_validate` endpoint couldn't tell whether a vault's MCP OAuth credential works. The endpoint tests the credential with a live probe of its MCP server, and that probe can be inconclusive, for example because of a network error or because a refresh succeeded but the new access token wasn't tested. Validating the credential again is the way to find out.